**Choosing a Follow-Up Prompt After Claude's Discovery Analysis**

After Claude has analyzed a set of discovery documents (the materials exchanged in litigation) and produced a legal memo, the conversation can continue. The right follow-up depends on what the lawyer needs next.

**If you need someone's exact words, ask for direct quotes.** Claude can pull the actual language from the record so that nobody has to sift through large documents by hand. In a dispute with a vendor, a lawyer might request the emails in which the vendor blamed the client for each missed milestone, organized by milestone, to compare past statements with current claims. Check each quote for accuracy before it enters a brief or a client communication.

**If a busy reader needs the conclusions, ask for a condensed version.** Claude can convert the analysis into another format, such as a one-page executive summary or memo. A version for a managing partner could cover the three biggest problems with the opposing case, the strongest evidence and recommended next steps, laid out to be scannable in 90 seconds.

**If one issue needs more depth, ask for a deep dive.** Claude can concentrate on a single area, such as violations related to change orders (formal records of a change in project scope), and gather every related email and document to give the complete story of each one.

Whichever follow-up you choose, confirm that document numbers match your discovery index and that dates align with your case timeline before relying on the result in briefs, filings or client communications. Claude speeds up the review process and does not replace it.